**Piloting a security server on one department**

A publishing house has written an AI security server to approve or reject employee prompts to Claude. The engineer wants only the marketing department covered at first and considered excluding every other team one by one.

Inference hooks, the Claude Enterprise feature that holds requests for that server's verdict, can target roles directly. On the settings page, under **Who is inspected**:

1. Turn on **Limit by role**.
2. Set **Inspect** to **Only selected roles**.
3. Select the roles in the dialog box that opens.

From then on, a member is inspected only when set to **Custom roles** and assigned a selected role. People set to anything else, such as **User**, **Owner** or **Primary owner**, go uninspected even if they hold a selected role. An Owner running the pilot therefore can't test it with their own prompts.